`AlertsInput` shows how the Go Model Context Protocol (MCP) weather server defines a tool's input. A tool is a function the LLM can call with user approval, and its input is an ordinary Go struct. Each field carries two tags: `json` gives the parameter name, and `jsonschema` gives the parameter's description. Here the parameter is `state`, described as a two-letter US state code.

```go
type AlertsInput struct {
	State string `json:"state" jsonschema:"Two-letter US state code (e.g. CA, NY)"`
}
```